The minimum custom data retention period on a Claude Enterprise plan is 30 days, so an Owner or Primary Owner cannot have Claude's stored chats and projects expire on a shorter schedule through this setting. Months are not measured by the calendar. Each month counts as 30 days, which makes a three-month retention period equal to 90 days.